Three files in the NVIDIA OpenShell quickstart for Claude Managed Agents each need a different step before an edit takes effect. For `agents/openshell-demo.md`, the agent definition, this command publishes a new agent version:

```sh
ant apply --yes .
```

For `policy.yaml`, create a new session, because `on-work.sh` reads the file each time it creates a sandbox. For the `Dockerfile`, restart `./start.sh`, which rebuilds the image, and then create a new session.